**Counting how often usage analyses are run**

At a logistics firm, Tomasz lets a few regional leads run analyses of how their teams use Claude. He asks them by email each month whether they ran any, and half never answer.

Those analyses are Smart Reports. A Smart Report is an aggregate analysis of the organization's usage over a date range. It can optionally be scoped to one or more directory groups, to a directory attribute's values, or to product surfaces. The Compliance API records `claude_insights_report_triggered` when one is triggered by an organization admin or by a delegate, meaning a member whom the organization allowed to run reports on a limited scope. The regional leads are delegates, so their runs fall under this type, as do Tomasz's own:

```http
GET /v1/compliance/activities?activity_types[]=claude_insights_report_triggered
```